**`tool_result` and `text` blocks can hold document text too**

`tool_result` and `text` blocks, like `attachment` blocks, can carry a document's text in an Inference hooks transcript. An AI security server for a Claude Enterprise organization should therefore check all three types when inspecting documents. One case narrows what is visible: when Claude is given only an attachment's file path, the transcript contains nothing of the file beyond the text that tools return from it.